`AnthropicVertex` covers one of two Google Cloud offerings in the Anthropic Python SDK: Claude Models on Google Cloud (Google managed). Its dependencies come from the `vertex` extra.

```bash
pip install "anthropic[vertex]"
```

The other offering, Claude Models on Google Cloud (Anthropic managed), has its own class, `AnthropicGoogleCloud`, and its own extra.

```bash
pip install "anthropic[google_cloud]"
```

`AnthropicGoogleCloud` is in beta. Give it a workspace ID by passing `workspace_id` to the constructor or by setting `ANTHROPIC_GOOGLE_CLOUD_WORKSPACE_ID` in the environment.